While porting a product-description generator for an online furniture shop to Rust, a developer starts on the usual wrapper: a loop around each Claude API call that sleeps and tries again after a failure.

That wrapper repeats work the library already does. The Claude API Rust SDK, the `anthropic` crate (currently in beta), retries failed requests itself. A plain call carries that behavior with no extra code:

```rust
let client = Client::from_env()?;
let params = MessageCreateParams::new(
    "claude-opus-5-6",
    [MessageParam::user("Describe an oak side table.")],
    16000,
);
let message = client.messages().create(&params).await?;
```

The imports are `anthropic::Client` and `anthropic::types::messages::{MessageCreateParams, MessageParam}`. A call can still end in an error, and the shop's code decides what happens then. It does so by matching on `anthropic::CallError`, for instance `CallError::Timeout`, or `CallError::Api` with a `kind()` of `ApiErrorKind::RateLimit`, and perhaps logging the product for a later batch.